The `invention-intake` skill in the ip-legal plugin of Anthropic's claude-for-legal repository uses practice-level context when matter workspaces are disabled, which is the default for in-house users. When they are enabled and no matter is active, it asks the user to say `practice-level` or to run this command:

```
/ip-legal:matter-workspace switch <slug>
```

It then loads the active matter's `matter.md` for matter-specific context and writes outputs to `~/.claude/plugins/config/claude-for-legal/ip-legal/matters/<matter-slug>/`. Another matter's files are never read unless `Cross-matter context` is `on`.